**Where WebRTC video is and is not available**

Firefox is the one browser in the feature matrix marked as lacking WebRTC video. Edge has it on Windows, Safari has it on macOS and through WebKit-based browsers on iOS, and Chrome has it on five systems: Windows, macOS, Android, iOS and ChromeOS. On Android, hardware variations mean that certain device models have their own limitations. This coverage applies to the Zoom Meeting SDK for Web, per the browser support reference in the partner-built Zoom plugin for Claude.